# Code review: a shared Claude Code launch script

A pull request adds streaming timer settings for two groups of Claude Code users.

```bash
# Microsoft Foundry users
export CLAUDE_ENABLE_BYTE_WATCHDOG=1

# Direct Anthropic API users
export CLAUDE_BYTE_STREAM_IDLE_TIMEOUT_MS=5000
# Fallback if aborts get noisy:
# export CLAUDE_ENABLE_BYTE_WATCHDOG=0
```

**Foundry line.** Please remove it. The byte-level watchdog, which aborts a stream when no bytes arrive, doesn't run on Microsoft Foundry. `CLAUDE_ENABLE_BYTE_WATCHDOG` and its event-level counterpart `CLAUDE_ENABLE_STREAM_WATCHDOG` force a watchdog on (`1`) or off (`0`) only on connection types that watchdog already covers.

**The `5000` value.** Five seconds is below the floor. Claude Code clamps `CLAUDE_BYTE_STREAM_IDLE_TIMEOUT_MS` to the range of 10 seconds to 30 minutes, so the effective timeout is 10 seconds. The event-level watchdog, which aborts when no response events parse, keeps its own timeout. If someone also sets `CLAUDE_STREAM_IDLE_TIMEOUT_MS`, the byte-specific variable takes precedence for the byte-level watchdog.

**Side effect on the first-byte deadline.** The direct API also runs a timer that aborts when response headers don't arrive. The script leaves `CLAUDE_STREAM_FIRST_BYTE_TIMEOUT_MS` unset, so on this connection `CLAUDE_BYTE_STREAM_IDLE_TIMEOUT_MS` changes that deadline too, as `CLAUDE_STREAM_IDLE_TIMEOUT_MS` would. Set the deadline explicitly to keep the two separate. If the script is later used in Claude apps gateway sessions, setting that variable turns the deadline on there.

**Commented fallback.** Add a warning: `CLAUDE_ENABLE_BYTE_WATCHDOG=0` disables the first-byte deadline along with the watchdog.

Suggested replacement for direct API users:

```bash
export CLAUDE_BYTE_STREAM_IDLE_TIMEOUT_MS=60000
export CLAUDE_STREAM_FIRST_BYTE_TIMEOUT_MS=180000
```